Before archiving an old game prototype, studio producer Malik wants to see every automated identity that still belongs to the project's Claude workspace, so that nothing the build team depends on gets overlooked.

The call that answers him is List Service Account Workspace Members, in the Claude API's beta organization API. It is a GET request on the workspace's collection of service accounts:

```
GET /v1/organizations/workspaces/{workspace_id}/service_accounts
```

Malik replaces `{workspace_id}` with the ID of the prototype's workspace. No service account ID appears in the path, because the request concerns the workspace's members as a group. Authentication takes an OAuth access token with the `org:admin` scope, which he can get by running `ant auth login --scope org:admin` or through a workload identity federation rule. Although the call only reads, an Admin API key is not accepted for it.